**Reaching Claude through Microsoft.Extensions.AI in a C# MCP client**

To talk to Claude, the C# Model Context Protocol (MCP) example client relies on Microsoft.Extensions.AI for its chat client. One chained expression produces it: the `ANTHROPIC_API_KEY` value is read from the application's configuration, the model `claude-haiku-5-5` is selected, automatic function invocation is switched on, and the result is built. That chain begins with `new AnthropicClient(...)` and crosses into Microsoft.Extensions.AI at `AsIChatClient`.

```csharp
// builder comes from Host.CreateApplicationBuilder(args)
using var anthropicClient = new AnthropicClient(new() { ApiKey = builder.Configuration["ANTHROPIC_API_KEY"] })
    .AsIChatClient("claude-haiku-5-5").AsBuilder().UseFunctionInvocation().Build();
```